FFmpeg converts a raw 720p YUV420 file captured from the Zoom Video SDK into an MP4. The command in the Raw Video Capture example of the Zoom plugin (anthropics/knowledge-work-plugins) describes the headerless input first, with its 1280x720 size, `yuv420p` pixel format, 30 fps frame rate and `rawvideo` type, then encodes it with `libx264`:

```cmd
ffmpeg -video_size 1280x720 -pixel_format yuv420p -framerate 30 -f rawvideo -i video.yuv -c:v libx264 output.mp4
```